**The Zoom Meeting SDK in Unreal: Lifecycle and Wrapper Layers**

Anthropic's knowledge-work-plugins repository on GitHub includes a partner-built Zoom plugin, found at `partner-built/zoom-plugin`. It is a Claude plugin for planning, building and debugging Zoom integrations. Inside its Meeting SDK skill, the file `skills/meeting-sdk/unreal/concepts/lifecycle-workflow.md`, titled "Unreal Lifecycle Workflow", describes the order in which a Zoom Meeting SDK integration in Unreal comes up, runs and shuts down.

The document calls this order the core sequence and gives it five steps:

1. The plugin or wrapper is initialized during Unreal project startup.
2. The SDK is initialized and the auth sequence runs, using the JWT/signature path.
3. The join or start flow takes place.
4. In-meeting events are handled through wrapper event interfaces.
5. Cleanup follows, with the session and its resources released.

The first two steps are preparation. An Unreal project brings up the wrapper at startup, then initializes the SDK and authenticates by JWT or signature, and after that it joins or starts a meeting.

The word "wrapper" refers to the Unreal-facing layer over the native SDK. The lifecycle document names two of them, a C++ wrapper and a Blueprint wrapper, and under the heading "Wrapper-Specific Risk" it warns that method availability is not the same in both. A method offered by one wrapper therefore cannot be assumed to exist in the other, and a developer who works through the five steps has to read them with the chosen wrapper in mind.